The pricing-promotions skill in Anthropic's anthropics/commerce-agents repository tells Claude, as the merchant agent, to stage a promotion in the same turn when the operator asks for one on named listings. If the operator gave no depth or no dates, Claude uses the smallest depth that meets the goal and the nearest window that fits their words. Both are named in the text, along with any reservation such as thin stock, and the operator decides from the preview. An open-ended or storewide discount is raised as a question instead of being filled in.